**Finance wants a short list: what carries over unchanged if we go from Amazon Bedrock to Claude Platform on AWS?**

Three things survive the migration. AWS IAM with SigV4 request signing remains an authentication method. AWS is still the party that invoices you. AWS commitment retirement also stays the same.

One billing detail does move, and your finance team should hear about it. On Bedrock, the billing channel is a native AWS service. On Claude Platform on AWS, which Anthropic operates, the billing channel is AWS Marketplace. The invoice keeps coming from AWS, but through a different channel.

For engineers, "SigV4 stays" refers to the method only: the SigV4 service name changes to `aws-external-anthropic`.